**Q: Why won't Claude forward an Outlook email that has a PDF on it? Would saving it as a draft work instead?**

A draft won't work either. The write tools in Claude's Microsoft 365 connector, which handle actions such as sending email on your behalf, don't support attachments. Sending, forwarding, and drafting all reject a message that has one, so the PDF is what causes the refusal.

Attachments aren't the only constraint on these tools. They are also subject to per-user limits on writes, sends, and recipients, which matters if you plan to have Claude send many messages or address a large group of people.